Running tools under `auto` does not free a Claude Managed Agents client from answering paused calls. If `auto` reaches no determination on a tool call, that call waits for the client's decision, exactly as it does under `always_ask`. A Go program using the Anthropic SDK's beta API sees both as an event on the session stream whose `EvaluatedPermission` equals `anthropic.BetaManagedAgentsAgentEvaluatedPermissionAsk`.

```go
for stream.Next() {
    ev := stream.Current()
    paused := ev.EvaluatedPermission == anthropic.BetaManagedAgentsAgentEvaluatedPermissionAsk
    if paused {
        fmt.Println("needs a decision:", ev.ID)
        // then send a confirmation with client.Beta.Sessions.Events.Send
    }
}
```